**Showing Claude a PNG file in a user message**

For Claude to look at a PNG through the Claude API, the encoded file is placed in the `content` list of a message whose role is `user`. The entry declares how the data is encoded and what format the image has. This Python example follows the Claude Cookbook's vision-with-tools recipe, where `get_base64_encoded_image` is a helper that returns a file's contents as a base64 string:

```python
{"role": "user", "content": [
    {"type": "image", "source": {
        "type": "base64",
        "media_type": "image/png",
        "data": get_base64_encoded_image("../images/tool_use/nutrition_label.png"),
    }},
]}
```

The inner entry is a content block of type `image` with a `base64` source.